**Honest beginner question: our logs mention a "workflow run" on self-hosted Claude Managed Agents. Who wrote that workflow, and where does it execute?**

The agent wrote it, and your own server executes it. The feature is called dynamic workflows, and it is in beta. When an agent faces a large task, it can write a script that starts many agents and then combines what they return. Your self-hosted Claude Managed Agents server runs that script in the background, and that background execution is the workflow run.

A typical case is a review of hundreds of documents: the agent writes a script that starts one agent for each document and merges their results.